An organization that wants to keep its existing IAM (identity and access management) configurations can run Claude Code through Amazon Bedrock, Gemini Enterprise Agent Platform or Microsoft Foundry, all of which integrate with those configurations. CloudTrail logging is part of the integration on AWS. Depending on the cloud provider, private endpoints and VPC isolation may be offered. The remaining route for deploying Claude Code is Anthropic Cloud, the SaaS option.